The head of a market research team hears an engineer propose letting their web research agent run code to trim what its tools return. She is doubtful, since their work has nothing to do with programming, and asks whether any measurement supports the idea.

Anthropic reported one in its April 2026 article on agent harness design. The test was BrowseComp, a benchmark that tests the ability of agents to browse the web. Giving Opus 4.6 the ability to filter its own tool outputs brought accuracy from 45.3% to 61.6%.

The pattern behind the result is code execution. The model writes code that expresses tool calls and the logic between them, choosing what to pass through, filter or pipe onward, and only the code's output reaches its context window. Anthropic presented the BrowseComp figure as an example of strong performance on non-coding evaluations using this pattern.